**Q: What does Anthropic's Statement auditor agent look for in financials?**

Statement auditor reviews financial statements for three things: consistency, completeness, and audit-readiness. It is one of the five finance and operations templates among the ten pre-built agent reference architectures that Anthropic has shipped for financial services work. A reference architecture is a template that packages the skills, tools, and data connections a specific workflow needs, and firms can customize it to their modeling standards, data sources, and review steps. Anthropic's guide for the financial industry says analysts review, iterate on, and approve the agent's outputs before anything moves downstream.